**Querying a Miggo security environment from Claude**

Someone who wants Claude to look up the endpoints, dependencies, vulnerabilities, findings, services or third-party integrations in their Miggo security environment needs a connection between Claude and Miggo's public API. An MCP (Model Context Protocol) server built for that API supplies the connection. It appears in the Claude marketplace under the name Miggo, at the address claude.com/marketplace/plugins/miggo.